**Can I actually reproduce Anthropic's BrowseComp and DeepSearchQA numbers myself, or do those come from some internal setup I can't access?**

You can reproduce them on the public Messages API. A Claude Cookbook notebook published on June 25, 2026 builds a Python harness that reproduces Claude's published agentic-search scores on DeepSearchQA and BrowseComp. It combines three features. Programmatic tool calling lets Claude run searches and fetches from code inside a sandbox. Server-side compaction summarizes the history of a long conversation so the agent can continue. Task budgets give the task a total token allowance. Compaction and task budgets are both enabled through beta flags. The harness also adapts to BrowseComp or to your own deep-research benchmark: you swap the dataset, change a few config lines, and replace the grader.